Ben tracks the size of his legal-drafting chatbot's conversations by reading only `input_tokens`. With prompt caching turned on, his total leaves out the tokens read from the cache, yet he needs a usable figure to decide when to summarize the history.

The traditional compaction example in the Claude Cookbook's "Session memory compaction" recipe (Anthropic Python SDK, `claude-sonnet-4-6`) adds three usage fields after each `client.messages.create` response:

```python
cache_read = getattr(response.usage, "cache_read_input_tokens", 0) or 0
total_input = response.usage.input_tokens + cache_read
self.current_context_window_tokens = total_input + response.usage.output_tokens
```

The `getattr` default and the `or 0` make a missing or empty cache count zero. The sum approximates the conversation's token count before the next user message, and traditional compaction compares it with a limit to trigger one summary. The example also prints `cache_read > 0` as its sign that the prompt cache was used.